**I figured the safe approach with data access requests is to demand as much proof of identity as possible, every time. Does Anthropic's privacy-legal plugin agree?**

It doesn't. The dsar-response skill in the privacy-legal plugin of Anthropic's claude-for-legal repository says identity checks for a Data Subject Access Request (DSAR) should be calibrated to risk, because errors run both ways. Over-verifying turns the DSAR process into a barrier, which the skill calls a "bad look with regulators." Under-verifying risks handing someone else's data to a fraudster. In practice, the skill treats an email address on file as usually sufficient for a low-risk request, and it lists extra steps such as an ID document for high-value accounts or deletion requests.